**A handler that would wait forever**

Suppose an application deletes a Claude Managed Agents (beta) session with workflow runs still open, the delete goes through, and a handler then blocks until it hears that the runs finished. It never hears, because no `workflow_run` event reports the end of those runs after such a delete. Letting the runs end before deleting avoids the problem. Had the application archived the session and the archive succeeded, the open run would have been ended by it.